**A timer in place of a provider function**

In Python SDK code, Okta federation to the Claude API stays current through a provider function that the Anthropic SDK calls as the access token nears expiry. At the command line the equivalent is a scheduled job that overwrites a file with a newly issued Okta token. This works because the `ant` CLI does not keep the first token it saw; each Workload Identity Federation exchange triggers a new read. Shells that stay open a long time need this refresh. The variable that points the CLI at the file is `ANTHROPIC_IDENTITY_TOKEN_FILE`.